**Combining a thinking budget with an effort level**

Suppose a developer wants to set a token budget for thinking and also control overall work per response, using a Claude model that offers only extended thinking. Just one model of that kind accepts the effort parameter: Claude Opus 4.5. The developer picks an effort level for the task through `output_config.effort` in the Messages API, and afterward decides how much reasoning depth is needed and expresses it as the thinking budget in `budget_tokens`.